An owner who prefers Canva gets the reorder plan as a Canva Doc made through the Canva connector: a fresh design on every run, named with the date, its tables converted to lists. A Notion preference yields a page made through the connector in a named destination, with nothing overwritten, while docx and md preferences yield a DOCX or markdown file. Should Notion or Canva be unconnected, the plan arrives as the default HTML visual artifact with that reason stated. These are instructions to Claude in the restock skill of Anthropic's Small Business plugin.